**MCP auth retry timing in a Managed Agents session**

The MCP auth retry in Claude Managed Agents is tied to a change in session status. When a vault credential turns out to be invalid for a declared MCP (Model Context Protocol) server, the session reports the failure in a `session.error` event. Authentication is then attempted again the next time the session moves from `session.status_idle` to `session.status_running`. The vault is the store that holds the server's credential, attached to the session through `vault_ids` at creation.